`voyage-context-4` produces one vector per chunk while capturing the context of the full document, with no manual metadata augmentation. This Voyage AI by MongoDB model is optimized for general-purpose and multilingual retrieval quality, and it succeeds `voyage-context-3`. Both are called with `contextualized_embed()`. Their 120,000-token limit applies only when `enable_auto_chunking` is set to `true`. Otherwise, the total across all inputs cannot exceed 32,000 tokens.